Tired of approval prompts, the developer of a support-ticket router considers allowing every shell command for the session so that his overnight eval rounds run smoothly. He is using `/claude-api hillclimb`, the loop that edits a Claude-powered app and re-runs a fixed eval.

A broad approval is the wrong choice here. The allowlist entry for the eval runner command, which is the session-wide permission that lets it run without a prompt, is the security boundary of the hill-climbing loop. Whatever that command executes runs under the user's standing approval. The entry should therefore cover only the one runner command. The runner's dependencies should also be pinned with a lockfile and installed with a command such as:

```bash
npm ci
```

He can get unattended rounds for the ticket router by allowing exactly his runner command and nothing wider.